The "Export Data" button starts an export of a Claude organization's data. A Primary Owner of a Team or Enterprise plan reaches it on the Claude web app or in Claude Desktop in four steps:

1. Click your initials in the lower left corner.
2. Choose "Organization settings" from the menu.
3. Open "Data and privacy."
4. Click "Export Data."